You have 5 minutes after a refusal on the Claude Messages API to claim a cheaper retry. Within that window, resend the identical request to a permitted fallback model, with the `fallback-credit-2026-07-01` beta on both calls. The refusal's `stop_details` holds the proof of credit, which the Python SDK exposes this way on the refused `response`:

```python
details = response.stop_details
if details and details.type == "refusal":
    token = details.fallback_credit_token
```

Pass that value on the retry in the parameter of the same name, `fallback_credit_token`, to redeem what the platform calls fallback credit.